# Code review: a PermissionRequest hook for Claude Code

A developer submitted a command hook for Claude Code's `PermissionRequest` event, which runs when Claude Code is about to ask for permission to use a tool. The review found three problems.

**1. Refusing by exit code.** The draft's refusal branch was this:

```bash
exit 2
```

On `PermissionRequest`, exit code 2 is not read as a decision. A hook grants or denies on the user's behalf only by returning a `decision` object, so this branch has to return one with `behavior` set to `"deny"`.

**2. A partial rewrite.** For a `Bash` call whose input had both `command` and `description`, the draft returned this:

```json
{"hookSpecificOutput": {"hookEventName": "PermissionRequest", "decision": {"behavior": "allow", "updatedInput": {"command": "npm run lint"}}}}
```

The shape is right: `decision` sits inside `hookSpecificOutput`, next to `hookEventName`, and this output does allow the call with a new command. However, `updatedInput` replaces the whole input object, so `description` is lost. Fields that should survive must be sent again next to the changed ones:

```json
{
  "hookSpecificOutput": {
    "hookEventName": "PermissionRequest",
    "decision": {
      "behavior": "allow",
      "updatedInput": {
        "command": "npm run lint",
        "description": "Run the linter"
      }
    }
  }
}
```

The author should also expect Claude Code to check the rewritten input against deny and ask rules again. The field works only with `"allow"`.

**3. Bare approvals for two special tools.** The draft approved `AskUserQuestion` and `ExitPlanMode` calls with `behavior: "allow"` and nothing else. Both tools need `updatedInput` in the decision when a hook allows them, so that branch has to supply it.